Before starting a subagent's call that shows up on the primary thread's stream, a Claude Managed Agents client using async tools should check whether a result for that call has already arrived. A result can precede the call event because denied or server-closed calls have their error result duplicated onto the primary stream, in no guaranteed order. That duplicate is the copy of the error result, and it may be missing for a subagent whose thread is archived. Managed Agents is in beta.